**Q: How do I get the self-hosted Agent Proxy to log to a file, and will it clean up after itself?**

Set `SELF_HOSTED_AGENT_PROXY_LOG_FILE` to an absolute path. Claude Code's self-hosted Agent Proxy then appends its log lines to that file in place of standard error. The variable has no default.

```bash
export SELF_HOSTED_AGENT_PROXY_LOG_FILE=/var/log/agent-proxy/proxy.log
```

Cleanup is your job, because the proxy doesn't rotate the file or cap its size. Rotate it with a tool such as logrotate, using the `copytruncate` option. Make sure the path is usable too: if the proxy can't use the log file, `claude self-hosted-agent-proxy run` fails to start and exits with status 2.